**Q: I could only dig up two old finals from my professor. I assume two is enough for the law-student plugin's exam-forecast skill to find solid patterns?**

Two falls short of that. The exam-forecast skill in Anthropic's claude-for-legal law-student plugin flags fewer than 3 past exams as a thin sample, where pattern inference is weaker. When only 1-2 past exams are available, its instructions tell Claude to say so explicitly, on the reasoning that "any pattern inferred from 1 exam is noise." The skill confirms the sample size during intake, so with two exams you should expect the thin-sample flag and treat whatever patterns it reports with that weakness in mind.